**Getting the API key to the reviewer agent**

Before a scheduled review agent can run, its process needs an Anthropic API key in the environment. The Claude Cookbook scheduled repository reviewer keeps the key in a `.env` file as the line `ANTHROPIC_API_KEY=your_key_here` and reads it at startup in Python:

```python
from dotenv import load_dotenv
load_dotenv()
```

The `load_dotenv` function comes from the `python-dotenv` package, which the recipe installs in the same command as the Claude Agent SDK at version 0.2.140 or later:

```bash
pip install -U "claude-agent-sdk>=0.2.140" python-dotenv
```